**Q: I followed a link to the encryption settings in the Claude Console, and there's nowhere to add a key. Was the feature moved?**

The location is still the Data retention page: https://platform.claude.com/data-controls/retention#encryption-keys. When the **Encryption keys** section is missing there, open the dropdown menu at the top of the page and select **Organization**. That section is where you click **Add key** to register an AWS KMS key for customer-managed encryption keys (CMEK) on Claude Platform.

The setup also expects that CMEK is turned on for your organization and that you're an Organization Admin. If your Console sidebar shows **Account managed by AWS**, follow the separate CMEK setup for Claude Platform on AWS instead.